A `"thread": { "type": "create" }` request that restarts a Claude API message thread from a threshold compaction summary (beta) has two placement rules. The `compaction` block, which holds the summary, goes in an `assistant` message with nothing ahead of it. If the request ends on an `assistant` message, that message may contain only the block. Break either rule and the API might answer without storing the request, so the following continue request gets a 404 error. Send the beta headers `message-threads-2026-08-12` and `compact-2026-01-12`.

```json
{
  "model": "claude-opus-5-6",
  "max_tokens": 16000,
  "thread": { "type": "create" },
  "context_management": {
    "edits": [{ "type": "compact_20260112", "pause_after_compaction": true }]
  },
  "messages": [
    {
      "role": "assistant",
      "content": [
        { "type": "compaction", "content": "Summary: the user is planning a garden layout and asked about spacing." }
      ]
    }
  ]
}
```